How large is a Claude model's context window, and how many tokens can it output at most? These are separate limits, and the Claude Models API reports each as its own integer on the model object. The output ceiling lives in the field named `max_tokens`, while the context window is found under `max_input_tokens`. This Anthropic Python SDK example reads both limits for Claude Opus 4.8:

```python
m = client.models.retrieve("claude-opus-4-8")
context_window = m.max_input_tokens
output_limit = m.max_tokens
```